The only technician at a small architecture studio has a mixed list for the week: look after the staff laptops, get ready for the monthly round of updates, and take control of a colleague's machine from a distance. He wonders how much of that list one assistant could cover.

If the studio runs Automox, the official Automox MCP server for Claude addresses each item. According to its Claude marketplace listing, it lets users manage devices, check compliance posture, run policies, prepare for Patch Tuesday, browse the worklet catalog and drive Splashtop remote-control sessions, "and more — all by asking." This works because the server, packaged as a Claude Desktop Extension, connects Claude to the user's Automox environment. The technician phrases each job as a request to Claude in natural language.